**Can API data show which Claude Tag block entries are waiting on approval rules?**

No field answers that question. A report built from `GET /domains` in the Claude Tag API (beta, Claude Enterprise organizations only) can separate allow entries from block entries and editable entries from read-only ones. Among a Bundle's read-only block entries, however, some may be read-only for another reason, such as having their own priority, while others have an approval requirement. An entry of the second kind looks like the rest and refuses requests just as a block entry does.